A freelance translator is drawing up next year's software budget and wants to know which subscription tiers she can choose from, and whether the figure she copies into her spreadsheet is what she will pay. Anthropic's pricing page for Claude (claude.com/pricing) compares seven plans in two groups. Four are for individuals: Free, Pro, Max and Ultra. Three are for organizations: Team, Enterprise (self-serve) and Enterprise (sales-assisted). Working alone, she compares the first group.

The listed figure may not be her final cost, for two reasons. Prices shown don't include applicable tax, so she has to add any tax that applies to her. Anthropic also states that price and plans are subject to change at its discretion, so she notes the date beside the number and checks it again before she commits.